**Logging why a runner was requested**

Priya, a platform engineer at a logistics company, sees her runner-starting script fire three times for one session and can't tell the runs apart. Her team uses Claude Code self-hosted environments (public beta on Team and Enterprise plans), where an orchestrator process runs a `spawn-runner` hook for each spawn request to start a runner on demand.

The hook is already told why it ran. Each spawn request's reason arrives in the `CLAUDE_RUNNER_SPAWN_REASON` environment variable, and logging it beside `CLAUDE_RUNNER_SESSION_UUID` ties every run to a session and a cause. The variable requires Claude Code v2.1.318 or later on the orchestrator, so Priya checks that version first, then adds one line:

```bash
printf 'session=%s reason=%s\n' "${CLAUDE_RUNNER_SESSION_UUID:-}" "${CLAUDE_RUNNER_SPAWN_REASON:-}" >> "$HOME/spawn-reasons.log"
```

The `:-` form matters because the reason can be unset.